A consultant sets up several small firms with Anthropic's Small Business plugin, and each firm keeps its books in different software. He wants to know where each client's country, currency and year end will be read from.

The plugin's smb-onboard skill names the tool for each accounting ledger:

- QuickBooks: `company_info`
- Xero: `get_organisation_info` and `get_organisation_financial_year`
- MYOB: `myob_get_financial_year_dates`
- NetSuite: `ns_getSubsidiaries`
- Zoho Books: `get_organization`

The skill tells Claude to read these once the first ledger connector is live and before the first recipe runs, so that the profile's country, currency and financial year end are filled in without questions. NetSuite carries a condition. Its tool gives country and currency, and Claude is to ask the owner for the year end if the connector does not expose it. For the consultant's NetSuite client, that may mean one extra question in the interview.